No `x-api-key` header appears in Anthropic's example call for downloading an artifact version's content from the Compliance API, part of the Claude API. The Download artifact content endpoint lists `x-api-key` as optional, and the example supplies its credential another way, as a bearer token read from a shell variable:

```bash
curl https://api.anthropic.com/v1/compliance/apps/artifacts/$ARTIFACT_VERSION_ID/content \
    -H 'anthropic-version: 2026-10-21' \
    -H "Authorization: Bearer $ANTHROPIC_COMPLIANCE_API_KEY"
```

The header doing the authentication there is `Authorization: Bearer $ANTHROPIC_COMPLIANCE_API_KEY`.